# Decision guide: which bundle to use when reconnecting a Claude Tag authorization server

A Claude Tag authorization server connection lives in one access bundle and applies wherever that bundle applies. When you remove a server and connect it again, you have to choose a bundle, and the original may be unavailable.

**Why might it be missing?** The **Access bundle** list in the connect dialog is incomplete by design. It omits, for example, the **Organization** bundle and the bundles that Claude Tag makes for a single channel, workspace or connector.

**How do you find out before removing the server?** On the **Federated agent access** page, go to **Cloud roles** and click **Connect an AWS role**. That dialog offers the same bundles. Search its **Access bundle** list for the server's bundle and leave with **Cancel**.

**If the bundle is listed, choose it again.** The `profile_id` in the server's tokens stays the same. Keep the **Token endpoint** as it was, and enter the previous audience in **Issuer URL**, or nothing if the server's row showed none. The connection becomes usable in the bundle's places as soon as you click **Connect server**, without **Methods** or **Path prefixes** limits, so set them again at once in **Edit connection**. Any prefixes must cover each path added to **Allowed API paths**.

**If it isn't listed, or no list appears, create a bundle for this server alone.** The move changes the `profile_id` and can change where the connection applies. Apply the new bundle only to the places the connection covered before.

**Why not borrow another existing bundle?** The connection would reach every place where that bundle already applies, and any place you added for the server would receive everything else the bundle contains.